Flume is a plugin listed in the Claude marketplace on claude.com, at https://claude.com/marketplace/plugins/flume. According to its listing, it finds and prices two groups of materials: ceramic and porcelain tile for floors and walls, and vinyl flooring. The stated geographic scope is projects in the US. An "Add to Claude" link appears on the listing page.